While fixing a billing bug in Claude Code, Amara asks a side question: how do the other modules handle retries? The answer involves reading many files, and her conversation fills with output she will never look at again. The bug discussion is buried somewhere above it.

She should route that side task through a subagent. A Claude Code subagent runs its own loop in an isolated execution context and hands back summarized results. The file reading happens there, and her main conversation receives only the key findings about retries.

The trigger is the one she noticed: a side task flooding the conversation with output that won't be referenced again. Besides this kind of context isolation, subagents suit parallel tasks and specialized workers. A research task that reads many files but returns only key findings is the typical example.